Priority Tier commitments on the Claude API are affected by the 1.1x multiplier for US-only inference, which is available on Claude 4.6 and later models. Each token consumed with `inference_geo: "us"` draws down 1.1 tokens from the committed TPM (tokens per minute). Other pricing multipliers, such as those for prompt caching, affect burndown rates in a consistent way.